"We can't try lower effort because we have no eval," says the developer of a property listing generator on the Claude API. Lower effort is a tradeoff, exchanging intelligence for cost, so it does need an eval. A minimal one is enough for a keep-or-revert decision.

He starts with about 20-30 real requests, pulled from production logs or written by hand, and freezes them so that every configuration runs the identical set. He chooses a way to judge each output. Then he writes a runner script that sends the frozen inputs through one configuration, records each output with its `response.usage`, and reports pass rate and cost per task.

Each configuration is one invocation, so a sweep is a loop over configurations. Because this is real API spend, he estimates it first as inputs × configs × baseline cost per task. The final production cutover calls for more, around fifty cases.